**Q: Cryo-EM tomography is so niche. How does Anthropic's bio-research plugin score something like that when it evaluates research impact?**

The plugin, found in Anthropic's knowledge-work-plugins GitHub repository, has a scientific-problem-selection skill that includes "Skill 3: Optimization Function Selection" (`references/03-optimization-function.md`). An optimization function here means the pair of metrics by which a project should be judged. Skill 3 uses cryo-EM tomography as a worked example under the technology development framework, whose two axes are how widely used a technology is and how critical it is. Cryo-EM tomography scores LOW on the "widely used" axis because it is complex, expensive and specialized. It scores VERY HIGH on the "critical" axis because it generates data that is impossible to get otherwise.